**Getting a second model's guidance during a Claude Code task**

Claude Code can consult another model for guidance at the key moments of a task. That feature is the advisor tool, and you enable or disable it with `/advisor [model|off]`. Name the second model as `opus`, `sonnet`, `fable` or a full model ID, keeping in mind that `fable` needs Fable access. January 2027 is when the advisor starts being turned off, since it has been deprecated.

```
/advisor sonnet
```